An operations administrator schedules a Python job to gather industry news at 3 a.m. Nobody will be awake to say yes each time the agent wants to look something up online.

The `allowed_tools` option of `ClaudeAgentOptions` in the Claude Agent SDK handles this. Claude can use any tool listed there freely, without asking for approval, which is critical for autonomous operation:

```python
from claude_agent_sdk import ClaudeAgentOptions

options = ClaudeAgentOptions(
    model="claude-opus-5-5",
    allowed_tools=["WebSearch"],
    setting_sources=[],
)
```

She should read the list as a pre-approval, not as the full set of tools. Tools left off it remain available, but they require approval before use. Read-only tools such as `Read` are the exception: they are always allowed by default, listed or not. To take a tool away altogether, she adds it to `disallowed_tools`, which removes it from Claude's context.